**Q: Our eval harness sweeps `temperature` and `top_k` over several values per model. The runs on Opus 4.8 and Claude Haiku 5.5 all die with 400s. Are my ranges off?**

Adjusting the ranges won't fix it; remove the parameters. The Claude API returns a 400 for the sampling parameters `temperature`, `top_p` and `top_k` on Claude Opus 5.6, Claude Sonnet 5.6, Claude Opus 5.5, Claude Opus 5, Fable 5, 5.1 and 5.2, Opus 4.8 and Opus 4.7.

Claude Haiku 5.5 returns a 400 for non-default sampling parameters, which is exactly what a sweep sends. Such settings often survive in code carried over from Haiku 4.5. There too, the fix is to take them out of the request.